**Which moderation approach costs least to put in place?**

Ranked by expense, human moderation sits at the top. Below it comes traditional machine learning, which still demands ML specialists, substantial engineering effort and infrastructure costs. An application owner who finds both too costly or too slow to set up has a third option for reviewing user posts. Using Claude, Anthropic's large language model, a sophisticated moderation system can be operational much more cheaply and significantly sooner.